A recipe importer should open only the link a cook pastes in. Its developer has been relying on a prompt instruction asking Claude not to follow links found inside fetched pages.

The web fetch tool in the Claude Messages API has an optional `url_sources` parameter for this. By default the tool may fetch URLs from three sources, and `url_sources` can turn off any of them or limit tool results to certain tools. It has one key per source: `user_input` for user messages, `client_tool_results` for client-side tool results, and `server_tool_results` for earlier web search or web fetch results. Each key defaults to `{"type": "all"}`.

```json
{
  "type": "web_fetch_20250910",
  "name": "web_fetch",
  "url_sources": {
    "client_tool_results": { "type": "none" },
    "server_tool_results": { "type": "none" }
  }
}
```

Only URLs in user messages remain fetchable, and others return `url_not_in_prior_context`. The parameter works with `web_fetch_20250910`, `web_fetch_20260209`, `web_fetch_20260309` and `web_fetch_20260318`.